**`This computer's managed settings require a sign-in to Anthropic`**

`This computer's managed settings require a sign-in to Anthropic` is the message that Claude Code prints before exiting when managed settings require the organization sign-in and the developer isn't signed in. Administrators use it to test the requirement: a developer who has never signed in, or who has run `claude auth logout`, runs `claude`. Should Claude Code start instead, check that its version is 2.1.336 or later and that developers' accounts can read the managed settings file.